A skincare shop owner asks Claude for two things in one afternoon: a talking-avatar promo video, then the same product photo shown from a new angle. Claude has the QuickDesign CLI skill, from the `quickdesign` plugin in Anthropic's claude-plugins-community GitHub repository, which teaches it to generate media with the `quickdesign` command-line tool.

The skill's decision tree picks the first document to open by job type. UGC (user-generated-content style), talking-avatar, promo, explainer and multi-segment ad requests begin at `pipelines/ugc-video.md` and continue to `models/seedance-2.0-r2v.md`. That route fits the promo. Image edits, meaning angle changes, state changes or multi-product compositions, begin at `models/nano-banana-2.md` and continue to `references/multi-reference-pattern.md`, which fits the new-angle photo. The two requests take separate paths because each job type has its own workflow, model card and reference notes.